**Every schema passes our per-schema check, yet the combined Claude Opus 5 request is over a limit. How?**

Your check measures the wrong unit. For structured outputs on Claude 5.5 and earlier models, including Claude Opus 5, the complexity limits apply to the total across all strict schemas in a single request, not to each tool or schema alone.

| What is counted per request | Limit |
| --- | --- |
| Tools with `strict: true` | 20 |
| Optional parameters (not in `required`) | 24 |
| Parameters with union types (`anyOf` or type arrays) | 16 |

Change the check so it sums these counts over everything the request sends. Two schemas with nine union-type parameters each look fine separately but total 18, which exceeds 16. Additional internal limits also apply on top of these three numbers.